**Which TestDino manual-run fields have to be JSON arrays?**

When Claude builds a create or update payload for TestDino's manual-run tools, two fields have a required type: each one must be sent as a JSON array. This is worded as a requirement in the TestDino plugin's `testdino-manual-runs` skill, which covers manual execution runs and their case-level results. The two fields that the requirement names are these:

```text
tags
linkedIssues
```